# `system` and `tools` for conversations already in progress

`system` and `tools` are part of what a Claude API request sends ahead of its thinking blocks, so a change to them can fail preserved thinking's prefix check and trigger the 400 "bound to a different conversation". While you repair the code that caused such a failure and move to an append-only design, give every running conversation the `system` and `tools` values from its own last successful request, and keep sending those.